**Q: Can Claude draw an architecture diagram in Miro from a PR?**

Yes, using the Miro connector from the claude.com marketplace. Under the use case "Visualize complex ideas", the connector's listing says Claude can take three kinds of input: a prompt, a PR (pull request) or a spec. From that input it can produce four named kinds of diagram, which are architecture diagrams, sequence-flow diagrams, ERDs (entity-relationship diagrams) and user-journey diagrams. The diagram is placed directly on the Miro canvas. An engineer could, for instance, give Claude a spec and ask for a sequence-flow diagram on the team's board.